**Case study: a coding eval six months on**

Consider a team whose coding assistant runs on the Claude API. The team has an eval (test cases plus a grader) that it has not touched since launch. A new prompt scores lower than the old one, and an engineer audits the eval before accepting that result.

The result rows hold the most serious finding. Runs that ended in an infrastructure error were recorded as failures, and cases where the assistant gave no answer were stored as negative answers. Both defects can make the reported numbers actively misleading, so they head the report. The remedy is a small change, adding a `status` field to each row, and the engineer makes it instead of only flagging it. Pinning a seed, normalising values before comparing them and randomising A/B are fixes of the same size.

A second finding concerns one expected answer, which describes a library's old behavior. The engineer writes: "Case 14's expected answer looks stale - the library changed its default in v3." Because the note gives both the case and the reason, the eval's author can check it directly.

The engineer closes by suggesting that the team treat the eval as a living suite, which involves three habits:

- Each new failure mode seen in production becomes a case.
- Saturated items, those that no longer tell the compared systems apart, are hardened.
- The judge, the model that grades outputs, is re-calibrated when it drifts.